Scientists using a literature-review app ask an agent to screen 400 papers. The app closes its connection when the screening batch reports that it ended. Sometimes the final answer never appears, because the agent had moved on to a second batch on the shortlisted papers.

With dynamic workflows in Claude Managed Agents (beta), each batch is a workflow run, one execution of a program the agent wrote to run many agents. When the agent reads the result of one run, it can start another. A single `workflow_run.status_ended` therefore closes one run only, and the app has to check again for open runs.

The app should keep reading the event stream, add every new `workflow_run.created` to its set of open runs, and remove each one as it ends. The work is done once no run is open and a later `session.status_idle` has `stop_reason` `end_turn` that the app's own request did not cause.